An ethics board member reviewing a device study wants a clear test for which surprising incidents call for special reporting beyond ordinary side effects. Anthropic's clinical-trial-protocol skill puts that test in protocol Section 8.4, where it defines an unanticipated problem involving risks to participants or others, per OHRP/FDA.

An incident, experience or outcome qualifies only when it meets all three criteria:

1. It is unexpected, meaning its nature, severity or frequency is not described in the protocol, consent form, investigator brochure or device labeling.
2. It is related or possibly related to participation in the research.
3. It suggests that the research places participants or others at greater risk of harm than previously known or recognized.

An event that satisfies one or two of these falls outside the definition.